**Can I reuse my `MessageNewParams` with the streaming tool runner?**

*My Go service already builds `anthropic.MessageNewParams` for `client.Messages.NewStreaming`. I figured I'd hand the same value to the Claude API's streaming tool runner.*

The runner is a beta feature of the Go SDK and takes beta types. Your request has to be a `BetaMessageNewParams`, which goes into the `BetaMessageNewParams` field of `anthropic.BetaToolRunnerParams`. The tools are a separate first argument of type `[]anthropic.BetaTool`:

```go
// tools is a []anthropic.BetaTool
// params is a BetaMessageNewParams
runner := client.Beta.Messages.NewToolRunnerStreaming(
    tools,
    anthropic.BetaToolRunnerParams{
        BetaMessageNewParams: params,
        MaxIterations:        5,
    },
)
```

The constructor is on `client.Beta.Messages`, and `MaxIterations` (5 in this example) is set on `BetaToolRunnerParams` next to the request. The context is passed later, to `runner.AllStreaming(ctx)`.